# Why Web Fetch refuses requests once api.anthropic.com is blocked

Fetches in Code sessions get refused when api.anthropic.com is unreachable, because Web Fetch consults that host about every domain. This affects Claude Desktop on a third-party provider (Claude Desktop on 3P) when a network team closes off the host after leaving Claude Enterprise, a step that is ruled out for deployments run from the Enterprise Admin Console. Where the block does go ahead, the preparation comes beforehand: give `skipWebFetchPreflight` the value `true`.